The filters on `memory_versions.list` narrow the change history of a Claude Managed Agents memory store (public beta), where each entry is a memory version, an immutable snapshot of one mutation. `memory_id` selects a single memory, `operation` a kind of change (`created`, `modified` or `deleted`), `session_id` a session, and `api_key_id` an API key. `created_at_gte` and `created_at_lte` bound the time range. This Python call lists only deletions:

```python
for v in client.beta.memory_stores.memory_versions.list(store.id, operation="deleted"):
    print(v.id)
```